**The `content` field of `system.message`**

`content` holds the text of a `system.message` event, the Claude Managed Agents (beta) event that gives an agent system-level context on supported models. The field accepts 1–1,000 text items. In the C# and Go SDKs it is written `Content`. This Python dictionary shows an event with a single item, which is the minimum:

```python
{
    "type": "system.message",
    "content": [
        {"type": "text", "text": "The user's current timezone is America/New_York."},
    ],
}
```